# The design of the Claude Code iMessage plugin

Anthropic's claude-plugins-official repository includes an iMessage channel plugin, which connects iMessage to a Claude Code assistant. The plugin is for macOS only. It depends on no external server and leaves the user no background process to keep alive. Its design splits into a reading side and a sending side, each with its own mechanism.

**Reading.** The plugin opens the Messages database at `~/Library/Messages/chat.db` directly and uses it for three jobs: history, search and detecting new messages. History and search are plain SQLite queries against that file, so they reach the full history rather than only the messages that arrived after the server started.

New messages are found by polling. Once a second, the plugin looks for rows where `ROWID > watermark`, the watermark being the row ID above which a message counts as new. At boot the watermark is set to `MAX(ROWID)`, the highest row ID then present, so a restart does not replay old messages.

**Sending.** Outbound messages go through AppleScript to Messages.app. The plugin calls `osascript` with `tell application "Messages" to send …`, and it hands over the message text and the chat GUID, the chat's identifier, through argv, the argument list. Passing them this way avoids escaping problems.

**Limits.** The AppleScript route sets the boundary of what the plugin can do. AppleScript can send a message, but it cannot tapback, edit or thread, since those actions require Apple's private API. The plugin's README directs users who need them to BlueBubbles, noting that it requires disabling SIP.